**Piloting Chat and Cowork unified through a role**

Chat and Cowork unified, the Enterprise setting for the new unified Claude experience that combines chat and Cowork, can be piloted with a single role. When turning on the organization setting, admins clear every other role they can in the list that opens. Some can't be cleared: built-in roles, and roles set to "All capabilities" or "All generally available". Users in those roles get the experience too, unless an admin moves them first.